**If Claude runs a scenario in our Excel model, how do we verify what it did?**

Claude lists exactly which cells changed, according to the what-if use case in Anthropic's guide "The AI Investment Firm." Given a scenario like "gross margin down 200 basis points and the buyback halves" or "exit at 9x in year four," Claude flexes the drivers in the analyst's Excel model and reports the cells it affected. With that list in hand, the team can check the math cell by cell. The guide says this lets the discussion focus on whether the assumptions hold.